Thinking tokens can appear on more than one turn's bill in a multi-turn Claude API conversation. On a model that keeps earlier thinking blocks, such as Claude Opus 5.5, the reasoning billed as output on one turn returns as input on the next, together with the earlier prompt and answer. Prompt caching bills those earlier turns, thinking included, at the cache read rate. That rate differs by model.